**Five things a Zoom surface plan contains**

Five items make up the planning answer for a Zoom product idea or integration goal. It names the Zoom surface that is recommended, then the supporting components that are required. Key tradeoffs and constraints come third, followed by a suggested sequence for implementation. The last item is a set of links to relevant skills for the next step. This format is specified by `plan-zoom-product`, a skill in the partner-built Zoom plugin for Claude in anthropics/knowledge-work-plugins.